**Q: How would I have known that I'd won the Claude 4 Invite Sweepstakes, and what happened to people who missed the message?**

Anthropic notified potential winners of the 2025 Claude 4 Invite Sweepstakes by email. You then had 72 hours to reply with the requested information, counted from the date the notice was sent. Missing that window meant forfeiting the prize, and Anthropic had the option of awarding it to an alternate winner. Delivery problems posed a separate risk: if a prize notification or the prize itself came back as undeliverable, the potential winner could be disqualified and an alternate could be selected.